A Ruby status check returns `nil` for two customers of a platform that offers Enterprise Frontier Safeguards (EFS). The platform removed the first customer's eligibility mark last week, so an empty `programs.efs` on that user profile is the expected result. It never removed the second customer's mark, so that case goes to the procedure named "A customer has no status." The same logic applies to `None` in Python and Rust, `Optional.empty()` in Java, and `null` elsewhere; C# and Go name the field `Programs.Efs`.